**Q: Pretty sure the Helm chart from the MCP tunnels research preview was called `mcp-proxy`. Am I remembering that right?**

You're thinking of the image. Chart 2, the research preview's Helm chart, is named `mcp-tunnel`, and `mcp-proxy` is the proxy image that it runs. Watch for a second use of the same string: `mcp-tunnel` is also the default install name in the Helm commands for MCP tunnels in Claude Enterprise. When you replace a tunnel marked "This is a beta tunnel", which covers chart 2, give the new install the name `mcp-tunnel-3` and keep its files in their own directory. Check removal commands carefully afterward, since one that names `mcp-tunnel-3` or runs in its directory acts on the new install.